**Say every refinish panel gets struck from an estimate in the desk_agent eval. The Acme manual still allows an hour for blending, doesn't it?**

It does. Step 9.4 of the fictional Acme Insurance manual in Anthropic's desk_agent eval sets the refinish allowance at 1.5 hours per Appendix A refinish panel surviving the area and duplicate checks, plus 1.0 hour for blending, which is allowed even when no panel survives. Payable hours are the lower of the billed hours and that allowance, and the labor rate cap applies. Paint and materials are paid at the lower of the billed amount and $40 times the payable refinish hours, held to $450 unless an itemized paint and materials invoice is on file. Neither refinish labor nor paint and materials is depreciated.